# Worked example: decoding three Compliance API setting updates

Suppose `GET /v1/compliance/activities`, the Compliance API activity feed, returns `ClaudeOrganizationSettingsUpdated` activities, and you collect these entries from their `updates` arrays:

```json
[
  {"type": "public_mobile_apps_enabled", "previous_value": true, "current_value": false},
  {"type": "managed_mobile_apps_enabled", "previous_value": null, "current_value": false},
  {"type": "organization_instructions", "previous_value": true, "current_value": true}
]
```

**Entry one.** `public_mobile_apps_enabled` reflects how the "Mobile app restriction" setting treats Claude's mobile apps other than Claude for Intune, for example Claude for iOS and Claude for Android. False means those apps are now blocked. Alone, it cannot tell you which option was picked, because "Block unmanaged apps" and "Block all mobile apps" both yield false. True or null would have meant "No restriction".

**Entry two.** `managed_mobile_apps_enabled` reflects the same setting for Claude for Intune. Of the three options, only "Block all mobile apps" blocks Claude for Intune, so false identifies that option. Under "No restriction" or "Block unmanaged apps" the value would be true or null. The null `previous_value` means the value had never been saved, which has the same effect as true: Claude for Intune went from unblocked to blocked.

**Entry three.** `organization_instructions` concerns the organization instructions, which are standing instructions for Claude that apply to every member. Two equal values might look like no change, but each value states only whether instructions were saved at that moment. True followed by true means that the text was edited. False followed by true would mean that instructions were added, and true followed by false that they were cleared. The entry never contains the wording, so neither the old text nor the new text can be read from it.